**Stream or raise the timeout: which one for production?**

*Both make my long Claude request go through in the Anthropic Go SDK on my laptop. The timeout is a smaller diff.*

Choose streaming. For long Messages requests, `client.Messages.NewStreaming()` is the recommended option, ahead of `option.WithRequestTimeout()`.

The smaller diff carries a network risk that a laptop test might not reveal. Some networks might drop connections that have been idle for a while, so a non-streaming request with a large `MaxTokens` can fail or time out without your ever getting a response from Anthropic. A non-zero request timeout gets you past the SDK's `streaming is required for operations that may take longer than 10 minutes` error, but an idle connection can still drop afterward.